Light research can take more than one query, with each round of results shaping the next. Anthropic said on May 7, 2025 that Claude can work this way through web search on the Anthropic API, acting agentically and running several progressive searches, and that it may refine queries behind the scenes for accuracy. The models supported at that launch were Claude 3.7 Sonnet, the upgraded Claude 3.5 Sonnet, and Claude 3.5 Haiku. Developers control this repeated searching by adjusting a parameter named `max_uses`.